The completion checklist of the Early Reachability Audit in the Claude Security plugin sets recording requirements for boundaries and orderings. Authentication boundary locations and the implemented state machine must be recorded with file:line. Every required ordering, meaning the message order against which the implementation is compared, must be recorded with its spec section, remembered quote or intent source, and labeled spec-verified, spec-recalled, code-reconstructed or unconstrained.